**`requestId` in `canUseTool` (TypeScript Agent SDK)**

`requestId` is a string that the TypeScript Agent SDK passes to the `canUseTool` permission callback. It carries the `request_id` of the `control_request` envelope for the permission request. A `control_response`, the reply to that request, must echo this value when the application sends it outside the SDK, for example as a signed HTTP POST. The echo lets the Claude Code process match the reply to the request. Claude Code v2.1.199 or later is required.

```typescript
requestId: string;
```